Producing the right output files is only half the job for a library-catalogue team writing a Python eval runner for their Claude book-tagging service. Their machine lacks `node` and `bun`, so their script stands in for the Claude API skill's `runner-scaffold.mjs` and should keep that scaffold's behaviour:

- the `--variant`, `--model` and `--reps` flags
- rep-aware filenames (one per repetition of a case) with resume
- backoff
- a per-case wall-clock ceiling
- a failure sidecar
- the harness-integrity gate

The gate is a sha computed over the runner file plus the files in `_state.json.harness_paths`. On a mismatch the script refuses to run until the user re-approves. As with the scaffold's `--approve-harness` flag, that approval comes from the person, and an AI agent working on the eval never grants it.